**Q: `UpdateAccountExternalStorage` sounds like it could repoint our bucket. What does it really do, and how do its sibling actions divide up?**

It changes a storage destination's display name. On Claude Platform on AWS, six `aws-external-anthropic` IAM actions control the storage destinations used by Enterprise Frontier Safeguards (beta), and a custom policy allows each on `Resource: "*"`:

| Action | What it permits |
| --- | --- |
| `RegisterAccountExternalStorage` | Connecting a destination |
| `ActivateAccountExternalStorage` | Running **Test setup** |
| `GetAccountExternalStorage` | Viewing one destination |
| `ListAccountExternalStorages` | Listing your destinations |
| `UpdateAccountExternalStorage` | Changing the display name |
| `DeregisterAccountExternalStorage` | Deleting a destination |

Deleting a destination does not delete the S3 bucket behind it. After a workspace uses the bucket, its destination can no longer be deleted.